**Getting the complete error for a failed plugin install in Claude Code**

The full text of a plugin install error appears in the plugin's details view. Open `/plugin` in a Claude Code session, go to **Discover**, choose the plugin, and press **Enter** so the install runs from its details; a failure there prints everything. This step is needed when the summary shown after failed `/plugin` installs keeps only the first line of a reason, as with git output from a failed clone. A shortened summary closes with `Installing a plugin from its details (Enter) in /plugin shows its full error.`